**I sell candles on Etsy and I'm always nervous that my discounts eat all my profit. Is there anything for Claude that can check this before I commit?**

Yes. Sale & Profit Check for Etsy is a plugin listed in the Claude marketplace, and it exists to let Etsy sellers check their profit before running a sale. You enter the discount you have in mind, and it shows what each listing would earn once Etsy fees and your own costs are taken out. It also points out which listings would lose money at that discount and how far the discount can go. For a candle shop, that means you can test a percentage off across your listings first and see the result per item.